Moving Claude Managed Agents sessions from a cloud environment to a self-hosted one (beta) changes who downloads and syncs memory stores, but leaves the ways to inspect memories as they were. You can trace each memory read or write by the agent among the regular tool events in the event stream. Memory versions and redaction operate just as in cloud sessions, and so does viewing or editing a memory in the Claude Console.